An administrator decides that Claude should stop running command-line programs for a clerical office. The next morning, an accountant reports that Claude can no longer open the Excel workbook she attached in Chat.

The change was to **Shell commands**, a Claude for Government setting under **Integrations** on the admin portal's **Config** page. It lets Claude run shell commands during tasks in Claude Desktop and Claude Code, and it is on by default. Turning it off also turns off two other things. One is **Advanced file analysis in Chat**, which lets Claude run code in a sandbox for data analysis; without it, apart from one exception, Claude cannot read Word, Excel, or PowerPoint files attached in Chat. The other is **Terminal panel tools**, which let Claude run commands in the Code tab's Terminal panel. Restoring the accountant's workflow requires **Shell commands** to be on.